Setting the certification status of a payments table to VERIFIED takes a single plain-language sentence in Claude Code. So does finding every table related to customer revenue, viewing the upstream lineage of orders_fact, creating and defining a glossary term called 'Monthly Active Users', adding a data quality rule that checks an email column for null values, or listing the data products in a Finance domain. These six tasks are the examples given in the marketplace listing for the Atlan plugin, which connects Claude Code to an Atlan data catalog.